**Letter to a Go developer joining the agents team**

Welcome. Your first ticket connects one of our Claude Managed Agents agents to a Model Context Protocol (MCP) server, a beta feature, so here is what I wish I had known.

Start from the JSON shape of a server declaration:

```json
{"type": "url", "name": "github", "url": "https://api.githubcopilot.com/mcp/"}
```

One such entry in `mcp_servers` defines one connection. All three fields are mandatory, and `"url"` is the only valid `type`. On Amazon Bedrock, AgentCore Gateways replace server URLs.

You will look for a place to put the token and find none. The agent only states where to connect. Authentication happens at session creation, which references a vault of credentials registered earlier. That lets one reusable agent serve sessions with different credentials while holding no secrets.

In the Go SDK the names change. The array is `MCPServers`, the endpoint is `URL`, and a toolset points at its server with `MCPServerName`. Our C# colleagues write `McpServers`, `Url` and `McpServerName` for the same three. Go and C# agree on the rest: `Tools`, `Type`, `Name`, `DefaultConfig`, `Configs`, `Enabled` and `PermissionPolicy`. When you read the Java or PHP services, expect `mcpServers`, `mcpServerName`, `defaultConfig` (with `defaultConfig.enabled`) and `permissionPolicy`.

One trap concerns `Type`. The server declaration needs it, but a per-tool entry in an MCP toolset's `Configs` does not take it, even though entries in the built-in agent toolset do. Likewise, the web settings available on `web_search` and `web_fetch` do not apply to MCP tools, so leave them out when you adapt existing configuration.